A tester, Mei, is writing up a layout bug on the checkout page. Claude has just looked at the page for her, and she wants an actual image file to put in the report instead of a description in the terminal.

Claude Code's Chrome integration, which links Claude Code to the Claude in Chrome browser extension, can keep a screenshot as a file when asked. In a session started with `claude --chrome`, Mei says so explicitly:

```text
Take a screenshot of the checkout page and save it to disk
```

Claude writes the image to disk and tells her the file path, so she knows where to pick it up. Chrome integration works with Chrome, Edge, and other Chromium-based browsers on a direct Anthropic plan (Pro, Max, Ultra, Team, or Enterprise) with a `/login` sign-in. It isn't supported in Windows Subsystem for Linux (WSL).